Two teams want their agents to consult a stronger advisor model more often. The first runs Claude Haiku 4.5 as the executor (the model doing the task) on work that is nearly all coding, so it should adopt the alternative Haiku block. The second runs an Opus executor and has not yet checked its transcripts, so it should add nothing for now. Only after seeing Opus skip consults that would have helped does that team reach for the Opus checkpoint block. Both blocks are Anthropic system prompts for the Claude API's beta advisor tool.